# Troubleshooting Claude API citations (Python)

Citations are a Claude API feature that links claims in Claude's answer to passages in documents you provide. These entries cover common surprises.

## The citations have no page numbers

Check the document type. A citation into a PDF includes `cited_text`, `document_index`, `document_title`, `start_page_number` and `end_page_number`. Plain text documents are located differently: you receive character positions, which identify exactly where in the text the information was found. If your block looks like the one below, character positions are the expected result.

```python
{
    "type": "document",
    "source": {
        "type": "text",
        "media_type": "text/plain",
        "data": article_text,
    },
    "title": "earth_article",
    "citations": { "enabled": True }
}
```

## I have an article as a string and no PDF

No conversion to PDF is needed. Citations support plain text, and the block above is the shape to use: `source` type `text`, media type `text/plain`, and the article in `data`.

## My display code assumed a simple text reply

Turning citations on makes the response more complex. It becomes structured data that holds citation information for each claim, so update the code to handle that structure.

## I sent several documents and can't tell which one was cited

Look at `document_index`, which identifies the document Claude is referencing and is meant to help when a request has more than one. The `document_title` field repeats the title you gave that document, such as `earth_article` in the block above.